By reflex, the developer of an orchard's harvest-tracking tool allows outbound TCP 443 on a new VM's firewall and nothing else. His two MCP servers run on other machines.

For MCP tunnels on Claude Platform (research preview), that rule covers one of three paths the Docker Compose host needs:

- `api.anthropic.com`, outbound on 443 TCP.
- The tunnel edge, outbound on port 7844. Both TCP and UDP are required.
- Each MCP server, at the address configured for it under `routes`.

`routes` belongs to the proxy config, `config/mcp-proxy.yaml`, and is a flat map from subdomain to upstream URL, for example:

```yaml
routes:
  echo: http://hello-mcp:9000
```

He adds 7844 TCP and 7844 UDP to the egress rules, then confirms that both harvest servers are running and answer from this VM at the exact addresses he plans to list.